# Diary of a deployment: one week of webhooks in a Go service

A Go service subscribes to the deployment and deployment run webhooks of Claude Managed Agents (beta). A scheduled deployment starts runs on a schedule, and each successful run creates a session.

**Monday.** The team creates the deployment, and `deployment.created` arrives. Moving the schedule by an hour sends `deployment.updated`.

**Tuesday.** The scheduled run sends `deployment_run.started` and then `deployment_run.succeeded`, both with the run ID in `data.id`. Success means that the session was created. The service fetches the deployment run and reads `SessionID`. C# uses that spelling too, Java has `sessionId`, PHP has `sessionID`, and the field is otherwise `session_id`. Subscribing to session events would also let the service follow the work.

**Wednesday.** An engineer triggers a manual run. No `deployment_run` event appears, because only scheduled runs emit them.

**Thursday.** Someone archives the environment. The scheduled run creates no session, so `deployment_run.failed` arrives with the same `data.id` as its started event, and fetching the run reveals the error details. An archived environment is an unrecoverable error, like an archived subagent, so `deployment.paused` fires. A recoverable failure such as a rate limit would not have paused the deployment.

**Friday.** After a fix, the team unpauses the deployment. `deployment.unpaused` confirms that the schedule has resumed.

**Saturday.** The agent is archived, which archives the deployment and sends `deployment.archived`. Archiving the deployment directly sends the same event. Had the agent been deleted, this scheduled deployment would have been archived at its next scheduled run, while a deployment without a schedule would not have been archived automatically.

**Sunday.** Permanent removal of the deployment sends `deployment.deleted`.